**Adding an MCP server URL that Claude already has**

A remote Model Context Protocol (MCP) server URL may already exist as a connector when you try to add it to Claude as a custom connector. The earlier entry can be found by checking your own connectors, or an Owner can look for it in Organization settings > Connectors. Claude signals this situation with one of two messages: "You already have a connector with this URL" or "Your organization already has a connector with this URL."